# Troubleshooting: "Goal cleared after an unrecoverable error" in Claude Code

**Symptom.** You set a completion condition with `/goal`, Claude was working toward it, and then a turn failed. A warning appears that begins with `Goal cleared after an unrecoverable error`, names a cause, and finishes with `Run /goal again to continue`.

**Meaning.** The turn hit an error that won't go away until you fix it, so Claude Code removed the goal. Other errors leave the goal set.

**Causes.** Failures that clear a goal include these:

| Cause | Condition or detail |
| :- | :- |
| Authentication failure | Applies when Claude Code manages its own credentials |
| Disk too full to renew your claude.ai login | Applies when Claude Code manages its own credentials; the warning shows `(disk full)` |
| Exhausted credit balance | |
| Context overflow | One that auto-compaction couldn't clear |
| Unavailable model | |

**Fix.** Resolve the cause that the warning names. For `(disk full)`, free space on the disk that holds the Claude Code config directory. Because the goal was cleared, fixing the cause doesn't bring it back. Set it again with `/goal <condition>`, for example:

```text
/goal all tests in test/auth pass and the lint step is clean
```

**Exception.** An authentication failure doesn't clear the goal when a host manages credentials for you, as the desktop app or a cloud session does. The host restores access on its own, so Claude Code leaves the goal active there.